A cached system prompt was still fully readable 8 minutes after being written to the Claude API's 5-minute prompt cache, because one extra request had touched it at the 4-minute mark. That extra request generated no output, read the entire 10,000-token entry, and wrote nothing new to the cache. Anthropic measured this three times per model on Claude Haiku 5.5, Claude Sonnet 5.5, Claude Opus 5.5, and Claude Fable 5.1 on October 20, 2026. The parameter value on the refreshing request was `max_tokens: 0`.